**`created_at` and `archived_at` on `BetaTunnel`**

`created_at` and `archived_at` are the two time fields of a `BetaTunnel` object, which represents an MCP (Model Context Protocol) tunnel in the Claude API. `created_at` is an RFC 3339 datetime string indicating when the tunnel was created. `archived_at` is an RFC 3339 datetime string indicating when it was archived, or null if it is not archived. The Tunnels API is in research preview, requires `anthropic-beta: mcp-tunnels-2026-06-22`, and may change without a deprecation period.